Customize > Skills, opened from Claude's left sidebar, lists every Skill available to the user. The list includes Anthropic's built-in Skills alongside any custom Skills the user has added. Skills are folders of instructions, scripts, and resources for specialized tasks, and they can be improved through iteration. A user can edit a skill manually, or ask Claude in chat to edit it, in which case Claude updates the skill's files.